**Troubleshooting: starting and locating the Git MCP server**

Git is an official Model Context Protocol (MCP) reference server whose tools let a model read, search and manipulate Git repositories. It is Python-based. The entries below cover three points of confusion.

**"I was about to launch it with `npx`."**
`npx` is the route for TypeScript-based reference servers. Python-based ones are used with `uvx` or `pip`, and `uvx` is the recommended choice:

```bash
uvx mcp-server-git@2026.11.27
```

**"I installed it with `pip`, but no server is running."**
The `pip` route has two steps: install the package, then run the module.

```bash
pip install mcp-server-git==2026.11.27
python -m mcp_server_git
```

Check the spelling in each line. The package name uses hyphens (`mcp-server-git`), and the module name uses underscores (`mcp_server_git`). The version separator differs between tools as well, with `@` for `uvx` and `==` for `pip`. Both routes should name an exact version. The package's PyPI page shows the current one; update the pin when a security fix comes out, and remember that dependencies fall outside it.

**"I am not sure I am reading the right repository."**
Look at the repository name. The current reference servers are in `modelcontextprotocol/servers` on GitHub, under `src/`, and the Git server is at `src/git`. That current set consists of Everything, Fetch, Filesystem, Git, Memory, Sequential Thinking and Time. A similarly named repository, `modelcontextprotocol/servers-archived`, contains example servers that are no longer actively maintained. Anything found there is provided purely as historical reference.